Claude's `POST` calls to an allowed host get refused when the Claude Tag allow entry still has its defaults of `GET`, `HEAD`, and `OPTIONS`. The fix is to send the full method list, old values plus `POST`, and omit `hosts` so they're preserved. In Python, with the beta Claude Tag API (Claude Enterprise only) and a `write:claude_tag` key, that is `domains.update`:

```python
client = anthropic.Anthropic()

domain = client.beta.organization.claude_tag.bundles.domains.update(
    "apr_01Tk7mWb4XcQ9dF2yLs8Vn3e",
    bundle_id="capp_011CZkZjLP1cWxj5EtMmdgbq",
    match={"methods": ["GET", "HEAD", "OPTIONS", "POST"]},
)

print(domain.match.methods)
```

The printed output is the entry's new method list.